**Sensible on paper, wrong in practice**

A criterion such as "the response cites at least one source from the context" reads well, yet it could hand full marks to a Claude-powered app's answer that cites something and misses the question. Rereading the rubric in the abstract will not expose a flaw of this kind. It shows up only when real outputs and their scores are placed side by side, which is the purpose of piloting the eval's grader on a handful of cases.